# Case study: two overlapping custom roles in a Claude Enterprise organization

An Enterprise plan organization wants a baseline for all staff and extra features for its marketing group. Custom roles fit this need, since each one is a set of permissions granting or restricting capabilities like chat, Claude Cowork, unified Claude, Claude Code, and web search, along with connectors the organization has added, such as Slack or Google Drive. All features below are enabled at the organization level, and all members involved have the "Custom" role.

**The "Baseline" role** grants Chat, which covers web, desktop, and mobile apps, plus Memory, which lets members use memory across conversations. It includes the Slack connector.

**The "Marketing" role** grants Web search in conversations, Code execution and file creation, and the Google Drive connector. It also grants Share projects, for sharing with other users, groups, or the organization, and Projects (beta), the new version of projects where Claude coordinates work across threads. Public projects, the capability for sharing with everyone in the organization, is withheld from both roles.

Priya belongs to groups carrying both roles. Because a feature is hers when any one of her custom roles grants it, she gets Memory from "Baseline" and Web search from "Marketing." If she disables memory in her own settings, it is off for her even though a role grants it.

Two situations come up later. Priya tries to share a project built in the beta version and cannot, because the new version of projects can't be shared. Then an Owner removes Share projects from "Marketing," and the projects the group had already shared remain shared, since turning the capability off leaves existing shares unchanged.